**What is the Dragonboat plugin I saw in the Claude marketplace?**

Dragonboat is a plugin listed in the Claude marketplace at claude.com/marketplace/plugins/dragonboat. Its listing describes it as a way to "Run agentic PDLC with Dragonboat's live operating context." The context it names covers the whole span of product work: strategy, insights, investments, products, portfolio, roadmaps, delivery and outcomes. In practice, the listing presents it as a way for teams to work from Claude with live data held in Dragonboat, from setting goals through to tracking results. The marketplace page carries an "Add to Claude" button for adding it.